**What's a good way to get a morning standup summary from Claude Tag that isn't just a rehash of yesterday's chatter?**

Ask for the items that are waiting on someone. This one message sets up a daily standup routine, meaning a job Claude runs on a schedule in your channel:

```text
@Claude every weekday at 9am Pacific, post a summary of open threads in this channel and anything that looks like it's waiting on someone.
```

The words "waiting on someone" matter, because they make the rollup surface actions and not only a recap. Claude posts the open threads and pending items in the morning, before the team starts the day. Change the time to suit your team, and keep a timezone in the message because schedules run in UTC.